**Question:** Am I right that when code in the Anthropic C# SDK sends API output back in a follow-up request, copying the typed properties one by one can lose data?

**Answer:** Yes. Models in the Anthropic SDK for C# are backed by raw JSON, exposed through `RawData` and `FromRawUnchecked`. Rebuilding an object from its typed properties drops fields such as `caller`.

The repository's contributor guide, CLAUDE.md, lists this among its common mistakes as "Losing wire data on the way back to the API." Its instruction is to carry the raw data across whenever API output is relayed into a new request.